A bicycle-repair app walks riders through a full drivetrain overhaul in one chat. Early replies are sharp, but the developer sees the answers get worse in the longest sessions, even though no request has run out of room.

Length is the likely cause, because Claude's response quality degrades as a conversation grows. Compaction in the Claude API addresses this. It replaces the older turns with a summary that Claude writes on the server, which keeps the active context small. The same mechanism keeps a long conversation or agent task inside the context window, so it also protects the sessions that would eventually overflow.

Two kinds exist, both in beta: compaction on demand and compaction at a token threshold. Compaction on demand is the one to use wherever it is available. It takes the `compact-2026-09-04` beta header and the top-level `compaction` parameter.